After adding a credential that lets Claude act in an outside tool from Slack, an admin with the **Owner** role or **Claude Tag Admin** permission will want proof that it was stored. In Claude Tag such a credential is called a connector, and a successfully saved one shows up in one of two groups, **Services** or **Custom hosts**. Both groups are found on the **Claude's connectors** tab, so checking that tab is the first step in verifying the save.